Three ranked changes end the design report produced with Anthropic's Design plugin, with the most impactful first and a why and how for each:

```markdown
### Priority Recommendations
1. **[Most impactful change]** — [Why and how]
2. **[Second priority]** — [Why and how]
3. **[Third priority]** — [Why and how]
```

Ahead of that list come Overall Impression (a first reaction of 1-2 sentences), Usability, Visual Hierarchy, Consistency, Accessibility and What Works Well. This Markdown layout is the output template of the design-critique skill in anthropics/knowledge-work-plugins.